A total of 832 people signed a petition backing the removal of old lead telecommunications cables from Lake Tahoe. The outreach behind those signatures relied on materials that turned complex technical information into something residents could follow, and Anthropic's case study says Claude helped prepare them for public engagement and petition drives. The signatures, described as showing broad community support, were collected by the Tahoe Lead Removal Project.